# Decision guide: which Zoom classic scope covers sharing or changing a whiteboard?

These questions map common whiteboard tasks to Zoom's classic OAuth scopes, the named permissions that Zoom associates with particular APIs. The pairings follow the scopes reference in the partner-built Zoom plugin for Claude, found in the anthropics/knowledge-work-plugins repository.

**Is the app changing who collaborates on one whiteboard?**
Choose `whiteboard_collaborator:write:admin`. It is associated with sharing a whiteboard to new users or team chat channels, updating whiteboard collaborators, and removing a collaborator from a whiteboard. If the app only calls Get collaborators of a whiteboard, the matching scope is `whiteboard_collaborator:read:admin`. The reference lists no non-admin version of either scope.

**Is it changing who collaborates on a project?**
Here both levels exist. Share a project to new users, Update project collaborators, and Remove the collaborator from a project fall under `whiteboard_project_collaborator:write` and `whiteboard_project_collaborator:write:admin`. For lookup alone, Get collaborators of a project falls under `whiteboard_project_collaborator:read` and `whiteboard_project_collaborator:read:admin`.

**Is it changing sharing settings rather than a list of people?**
Update whiteboard share setting has its own pair of scopes. Pick `whiteboard_share_setting:write` for your own whiteboard sharing settings, or `whiteboard_share_setting:write:admin` for the account's.

**Is it editing or deleting the whiteboard itself?**
The scope `whiteboard:write:admin` is associated with two APIs, Update whiteboard basic information and Delete a whiteboard. Collaborator and share-setting APIs are not on its list, so an app that also performs those tasks needs to look at the scopes in the earlier answers.